**Q: I wrote an `is_path_allowed()` helper that tests a path against my MCP server's approved roots. Where does it go? Only in the tool that opens files?**

Call it in any tool that accesses files or directories, and call it before the tool performs the actual file operation. That covers a tool that reads a directory as well as one that works on a single file, such as a video converter that takes a path. Roots in the Model Context Protocol (MCP) are the local files and folders a server is allowed to access, and the MCP SDK doesn't enforce them automatically. A tool that skips your helper therefore gets no root check from the SDK.